Lucia's test agent acts one way on her laptop and another way on a teammate's, although both run the same Python file with the same model, `claude-opus-5-5`. Her code never says which settings to load, and she has customized Claude Code heavily on her own machine.

The Claude Agent SDK's default is a likely cause. Since claude-agent-sdk 0.2, leaving `setting_sources` unset in `ClaudeAgentOptions` loads every settings source, including the user's personal `~/.claude` settings, just as interactive Claude Code does. Her own customizations therefore come along with each run.

For a run in isolation, she passes an empty list:

```python
from claude_agent_sdk import ClaudeAgentOptions

options = ClaudeAgentOptions(
    model="claude-opus-5-5",
    setting_sources=[],
)
```

An empty list and an omitted option mean opposite things here. If the tests need the repository's slash commands or `CLAUDE.md`, she uses `setting_sources=["project"]`, which loads only the project's `.claude/` directory.